A QA analyst ran a desktop task yesterday, closed the terminal, and now needs to show a colleague what was sent to Claude and what came back. The scrollback is gone.

The record still exists on disk. The macOS agent in Anthropic's computer-use-best-practices quickstart, found in the claude-quickstarts repository, writes everything it sends or receives to a folder named for the time of the run:

```
runs/<timestamp>/
```

The folder holds a transcript in JSONL format along with the screenshots as JPEG files. The purpose is replay: a saved run, called a trajectory, can be opened later in the quickstart's Streamlit trajectory viewer. The analyst starts the viewer and picks yesterday's run:

```bash
python -m streamlit run dev_ui/trajectory_viewer/app.py
```